**Tool use in Go means the beta client, right? And after the first request I only send what's new?**

Neither holds for a hand-written loop. The Go SDK's tool runner is in beta, but the Claude Go SDK's sample manual tool loop imports `github.com/anthropics/anthropic-sdk-go/v2` and calls the non-beta `client.Messages.New`:

```go
resp, err := client.Messages.New(context.Background(), anthropic.MessageNewParams{
    Model:     "claude-opus-5-6",
    MaxTokens: 16000,
    Messages:  messages,
    Tools:     tools,
})
```

That call sits inside the `for` loop, so each request carries the full accumulated `messages` history: the original question, Claude's replies and your tool results so far. The same `tools` slice goes out on every request too, including the ones that deliver tool results.